**Q: I figured I could wipe all the headers on our Claude telemetry destination by sending `"headers": null`. Is null a general reset for any field?**

No. In the Claude API's beta Update a Telemetry Destination request (`POST /v1/organizations/telemetry_destinations/{destination_id}`), only these accept `null`:

- `display_name`
- `traces`
- `traces.endpoint_url`
- `traces.content_mode`
- `traces.max_content_bytes`
- individual values inside `headers`

The `headers`, `state` and `workspaces` fields themselves can't be `null`. To remove headers from the destination (your OpenTelemetry export target), name each one in the map and give it a `null` value:

```json
{"headers": {"x-collector-token": null, "x-team": null}}
```

To leave `headers`, `state` or `workspaces` unchanged, omit the field. Stored headers are still removed if the same request changes the endpoint's hostname or port.